Eighty percent is the threshold an educator has to reach on the last assessment of Claude Academy's pK–12 course. Scoring exactly 80% is enough, and higher scores pass as well, while a lower result does not. This pass mark belongs to the Course Quiz that concludes AI Fluency for pK–12 Educators.